Individual is the account type, Artifacts is the feature, and Claude is the product: these three labels classify the change that lets people accept an artifact invite with an account they already have, even if the invite went to a different email address. The labels belong to the December 10, 2026 entry in the Claude changelog, titled "Accept artifact invites with your existing Claude account."